A chemistry lab's notebook assistant, untouched since it was built on Claude Haiku 3.5, runs calculations and edits protocol files. A new graduate student finds a colleague's notes on moving from Claude Haiku 4.5 to Claude Haiku 5.5 and asks whether they are enough.

They are necessary but incomplete. Messages API code on Claude Haiku 3.5 or Claude Haiku 3 makes every change that Claude Haiku 4.5 code makes, replaces its old model ID with the platform's Claude Haiku 5.5 ID, and adds these:

- If it uses the `code_execution_20250522` tool, move to `code_execution_20250825` or later.
- If it uses the text editor tool, move to `text_editor_20250728`.
- Handle the `refusal` and `model_context_window_exceeded` stop reasons.
- Allow for trailing newlines wherever tool call string parameters are matched exactly.
- Review the prompts.